An `IllegalArgumentException` raised while registering a Java tool class for Claude can mean that the class's derived JSON schema contains something disallowed. A `Map` field is one such cause, and the `minimum` keyword is another. The Anthropic Java SDK makes this check locally and by default, within `addTool()` on the builder of the beta `MessageCreateParams` class.

```java
static class Tally {
    public java.util.Map<String, Integer> counts;
}

// createParamsBuilder is a beta MessageCreateParams.Builder
createParamsBuilder.addTool(Tally.class); // rejected: Map field
```